**Q: Our Claude traffic goes through Amazon Bedrock and Claude Models on Google Cloud (Google managed), and we have an organization on Claude Platform on AWS. Could that one hold our end customers' user profiles, and is there a catch?**

It can. For those two platforms, an organization on Claude Platform on AWS is an accepted alternative to an organization on the Claude API as the place where you create user profiles. The catch concerns enforcement: a profile's enforcement fields, which show restrictions and bans, don't always report them on Claude Platform on AWS. Decide before you link AWS accounts or Google Cloud projects, since you can't unlink them yourself. If you also serve end customers on the Claude API, create the profiles in the organization that serves them there.